**Telling the Plugins API which Plugin to delete**

To pick the Plugin that a deletion request targets, a Claude Enterprise organization puts that Plugin's ID at the end of the URL path. The ID is a string beginning with `plugin_`, so a complete request line looks like `DELETE /v1/organizations/plugins/plugin_01JyHfbRkZvD1gW7oTqXc3Ne`. No other path parameter exists on the Claude API's Delete Plugin endpoint. The one that holds the ID is named `plugin_id`.